A developer prototypes a board-game rules referee on the Claude API with Claude Mythos Preview, giving the model a set number of tokens to reason through disputed moves. The company's production systems run on a cloud provider, and he expects to move the same model and setting there.

The setting is extended thinking: `thinking.type: "enabled"` plus `budget_tokens`, a target Claude thinks against before answering. For Claude Mythos Preview it is listed only on the Claude API's Messages API. Amazon Bedrock, Amazon Bedrock (bedrock-runtime), Claude Platform on AWS, Claude Models on Google Cloud and Microsoft Foundry don't list extended thinking for that model.

To keep a thinking budget with Claude Mythos Preview, the referee stays on the Claude API. If the move to a cloud platform takes priority, Claude Haiku 4.5 has extended thinking available on all of them.